A streamed Claude response arrives in pieces called deltas, yet an application often needs the whole message afterward: its content, any tool calls, why it stopped and its usage. Concatenating deltas by hand is the wrong approach in the Claude Java SDK. Hand every event to a `MessageAccumulator` and let it construct the complete message.

```java
import com.anthropic.helpers.MessageAccumulator;

MessageAccumulator accumulator = MessageAccumulator.create();
// pass each stream event to accumulator::accumulate, then:
Message message = accumulator.message();
```